Spell checking in the Claude Code prompt input has fixed limits for a checker program (aspell, hunspell or ispell) that fails or stalls. After one failure, whether at startup or later in the session, Claude Code restarts the checker. A second failure in a row ends checking until you restart Claude Code. Slow answers are counted separately: whenever the checker takes more than 15 seconds, the words Claude Code was waiting on stay unmarked, and the third such delay stops checking until you restart Claude Code.